**Baseline comparison in MCP Inspector load tests**

Baseline comparison is a way to gate an MCP Inspector load test on "no worse than last time". A load test calls a Model Context Protocol server repeatedly and concurrently and ends with a latency and error-rate summary. You save the summary of one run, then compare later runs against that file with `--load-baseline`. It is the better fit when an absolute threshold, such as a fixed p99 limit set with `--load-max-p99`, would be awkward, because such a number has to be chosen and then chosen again as the server changes.